**Q: The keys in an MCP task's `inputRequests` look random. Do they mean something, like a method name or a priority?**

They carry no such meaning. SEP-2663, the MCP Tasks Extension proposal (created 2026-04-27, Final), describes the keys as arbitrary identifiers whose purpose is matching requests to responses.

The field belongs to `InputRequiredTask`, the shape of a task that is waiting for client input:

```ts
export interface InputRequiredTask extends Task {
  status: "input_required";
  inputRequests: InputRequests;
}
```

In this TypeScript definition, `inputRequests` holds server-to-client requests that need to be fulfilled while the task executes. Use each key only to pair a request with its answer, which the client SHOULD send in the `inputResponses` field of a `tasks/update` request. The proposal is a historical record, so the current MCP specification prevails where the protocol has since changed.